Marek already runs Claude Code inside an unprivileged Docker container and wants a second layer that restricts each shell command. After he turns that layer on, he sees this error:

```
Can't mount proc on /newroot/proc
```

The layer he wants is Claude Code's built-in Bash sandbox, which uses operating system primitives to restrict the filesystem and network access of Bash, PowerShell, and Monitor tool commands. It can be layered inside a container for per-command restrictions, and the `/sandbox` command opens its panel. Unprivileged containers like Marek's need one extra setting, `enableWeakerNestedSandbox`, which Claude Code's documentation describes under that same error message. With both layers, the container encloses the whole Claude Code process, including MCP servers and hooks, and the Bash sandbox adds limits on individual commands.